A connector setting or error message with "Okta" in its wording ties the connector to one identity provider, so developers should leave provider names out of both. Provider-specific detail belongs in the setup documentation, as a brief section per provider placed after the general steps. This is how a Claude connector stays ready for any provider when it accepts identity provider-issued assertions through Enterprise Managed Auth, a Claude Team and Enterprise plan feature.